A startup building a data-analysis agent wants past conversations in its own database so it can manage them alongside its other records. The developer plans to host just the machines where the agent runs code, and assumes conversation history will land there too.

That plan describes self-hosted sandboxes, where you host only the sandboxes and Anthropic runs the rest of Claude Managed Agents. Whenever Anthropic runs Managed Agents, this case included, Anthropic stores each session's transcript, meaning its history, until you delete it. Legacy zero data retention (Legacy ZDR) doesn't cover those transcripts.

The fit for this goal is self-hosted Claude Managed Agents, in which you run the server, its database, and the sandboxes, and store each transcript yourself. Model calls still carry the conversation to your inference provider, the service that answers them. Access can be requested through your Anthropic account team.